A product manager for a project-tracking app wonders how an AI that writes code and edits files could fit into the shared workspace where his customers' teams already work together. He would like to see how another company handled it before he drafts a proposal.

Notion offers one case. It used Claude Managed Agents, Anthropic's platform for building and shipping agents, to build External Agents. These pair Claude's coding and file-editing strengths with Notion as the place where teams collaborate.

He can watch it in Anthropic's on-demand webinar "How to ship and scale agents with Claude Managed Agents". The webinar includes a demo by Eric Liu, Product Manager at Notion, of how Notion built External Agents. The demo follows the hands-on build of an incident-investigator agent, so he should look for it after that part.